**Q: A static API key per tool is fine for a basic agent setup, right?**

No. Anthropic's "Zero Trust for AI Agents" guide states: "Static API keys are not acceptable for tool authentication, even at Foundation." The rule therefore applies at the guide's Foundation level too.

Requiring authentication for tools is the right idea, though. The guide wants tool access controlled outside the agent level as well as within it, in case the agent or its environment is compromised, and it calls tool authentication the easiest way to do that. It names two methods: certificate-based authentication on an API interface, or short-lived tokens bound to the calling agent's identity.